**Zoom Video SDK on iOS: what order do the join steps go in?**

The iOS Session Join Pattern in the Zoom plugin for Claude (anthropics/knowledge-work-plugins) puts everything in one Swift function, `func joinSession(sessionName: String, userName: String) async throws`. It fetches a token, initializes the SDK, sets the delegate, joins the session, and then starts audio and video:

```swift
func joinSession(sessionName: String, userName: String) async throws {
  let token = try await tokenClient.fetchVideoToken(sessionName: sessionName, userName: userName)

  try videoSDK.initialize(with: initParams)
  videoSDK.delegate = self

  try videoSDK.joinSession(
    sessionName: sessionName,
    userName: userName,
    token: token
  )

  try videoSDK.audioHelper.startAudio()
  try videoSDK.videoHelper.startVideo()
}
```

Only the token fetch is awaited. The example's notes add that media should start after the successful join callback when possible.